To hide sensitive data from agents in a Zoom Cobrowse SDK session, the initialization setting to look up is `piiMask`. Letting an agent control the customer's page, the feature called remote assist, leads to `remoteAssist`. Adding annotation tools involves two settings, `allowAgentAnnotation` and `allowCustomerAnnotation`. The zoom-cobrowse-sdk skill in the Zoom plugin for Claude makes these connections, pointing to each setting's entry in `references/settings-reference.md`.